**Q: We keep getting asked who has accounts, which apps are in use, and what AI agents are around. What does Reco's connector give Claude for that kind of inventory?**

Thirteen tools on Reco's Claude marketplace listing cover identities, apps and assets. For people and their groupings there are `list_identities`, `list_accounts`, `list_groups` and `list_external_business_units`. Applications are handled by `list_apps`, `list_app_instances`, `list_apps_comments`, `list_saas_to_saas` and `list_integrations`. AI agents have their own tool, `list_ai_agents`. The remaining three are `list_devices`, `list_files` and `list_ip_addresses`. Claude reaches these tools through Reco's MCP server, which connects it directly to your Reco tenant. You don't have to phrase requests by tool name, since the listing says live data such as identities and discovered agents can be queried in plain language.